**Tracking a bucket while every event type is silent**

All events to a Claude API organization webhook endpoint (beta) might go missing for a while, not just those of one type. One cause is a failure of the encryption key on your default workspace, if that key encrypts the endpoint's signing secret, name or description; the gap can last until the key works again. To follow a customer-owned storage bucket in the meantime, read the field that remains current during the failure, `status.healthy`.